Caylent, a cloud consultancy that works on Amazon Web Services, commented on the migration of 257 Oracle objects that its agentic delivery system, Caylent Accelerate, completed for a software asset management company. The team's remark, as quoted in Anthropic's Caylent case study, was: "The economics hold whether the migration is large or small." That engagement was smaller than Accelerate's 2,500-procedure migration for the software company Arborgold.